The code execution tool in the Claude API, a server-side tool that runs Claude's code in a sandboxed container, supports uploads in three categories. Data files can be CSV, Excel (.xlsx or .xls), JSON or XML. Images can be JPEG, PNG, GIF or WebP. Text files include .txt, .md, .py, .js and similar formats.